# Two different roles in Claude Managed Agents on Amazon Bedrock

An agent created through the beta Create Agent endpoint on Amazon Bedrock involves two roles that are easy to confuse: the role in `execution_identity` and the execution role of the session's sandbox.

The first is part of the agent's definition and is mandatory:

```json
{"execution_identity": {"type": "aws_role", "role_arn": "<role ARN>"}}
```

It names an IAM role in your account that a session of the agent can take when the create-session request names no role. It acts as a fallback and sets no boundary, because a create-session request can name another role. Anyone reading `execution_identity` as a restriction on the roles of an agent's sessions is misreading it.

The second role belongs to the sandbox, and `execution_identity` does not set it. The difference matters for skills. An agent's `skills` array lists up to 20 folders, each either a `sandbox_path` entry (a folder inside the session's sandbox) or an `s3_mount` entry (a folder in S3). For both kinds, the session's agent must have the `read` tool enabled.

An `s3_mount` entry has the fields `s3_uri`, `region` and `mount_path`. Whenever the session's sandbox starts, the S3 folder is mounted read-only at `mount_path`. The identity that must be able to list and read that folder is the sandbox's execution role, so S3 permissions granted only to the role in `execution_identity` do not satisfy the requirement.

One account-level condition applies regardless of permissions. Where S3 folders and files are not turned on for your account, every request that names an `s3_mount` entry fails with a 400 error, and the remedy is to ask your AWS contact.